**Q: What do I type after the customize command in ai-governance-legal? Exact setting key?**

An exact key isn't needed. The `/ai-governance-legal:customize` skill in Anthropic's claude-for-legal repository accepts either the name of a section of your practice profile (the plugin's saved record of your positions) or a description, in your own words, of what you want changed. Its argument hint reads:

```
argument-hint: "[section name, or describe what you want to change]"
```

Naming "risk posture" works, and so does explaining the adjustment in a sentence. The skill's description also lists the kinds of requests it is meant for: "change my [thing]", "update my profile", "edit my config", "tune my playbook" and "customize".